A chain of veterinary clinics let its staff ask Claude about appointment records held on a private server. After a security scare, the link to that server was shut down for good, and the clinic's administrator wonders whether anything in the Claude settings still needs cleaning up.

That link was an MCP tunnel in Claude Enterprise, and the compromise response has a step for this. An Owner (Owner or Primary Owner) opens **Organization settings > Connectors** at https://claude.ai/admin-settings/connectors and removes every custom connector that points at the compromised tunnel's domain. If this tunnel's connectors have already been removed, the step is skipped.

The old entries have no future use. Archiving a tunnel is permanent, and the connectors are added again with new URLs once the replacement tunnel is set up.